**Managing telemetry destinations on Claude Platform programmatically**

*We keep all our setup in scripts, and I'd really like to avoid clicking around the Console. Is there an API for the places Claude Platform sends OpenTelemetry data, and can it check that one works?*

There is: the telemetry destinations API. A destination is what you add to set up OpenTelemetry API tracing on Claude Platform. This API is in beta and operates at the organization level. It offers create, list, update, delete and test requests, and these cover telemetry destinations and their workspaces. The test request is the one to look at for your second question. Because workspaces are covered too, a script can handle both the destination and the workspaces tied to it. Keep the beta status in mind when you build on it.